**I inherited a forecasting model from a colleague who left, and I can't tell where half the numbers come from. Can Claude help me make sense of it, and can I check its answers?**

Claude for Excel, the add-in for Pro, Max, Team, and Enterprise plans, helps with this. Ask it to trace assumptions, explain a formula, or walk through how a figure was derived. For example:

- "Walk me through how the revenue number in cell C42 is calculated."
- "What assumptions drive the gross margin forecast?"

Its answers come with cell-level citations, which are references to specific cells in your workbook. Clicking a citation takes you to that cell, so you can look at the formula or input yourself.